The Adversity Preparation phase (Skill 6) of the scientific-problem-selection workflow in Anthropic's Bio-Research plugin contains Literature Integration Point 5. That search looks for historical examples of productive pivots, for how others capitalized on adversity, and for second-generation projects that emerged from failures. The phase has four deliverables: an anticipated crisis catalog, upgrade strategies for each crisis, a project ensemble map showing the family of related projects, and resilience rituals and protocols.